Yuki runs observability for an engineering department. Her dashboard receives Claude Code log events, but she matches events to messages by comparing timestamps, cannot tell where a tool came from, and sees long content cut off.

Claude Code's OpenTelemetry output gained what she needs in version 2.1.214, released on July 18, 2026. That version added three attributes to OpenTelemetry log events, `message.uuid`, `client_request_id`, and `tool_source`, for message-level correlation and tool provenance (the origin of a tool). Yuki can query on those attributes and retire the timestamp matching.

The cut-off content comes from a 60 KB truncation limit on OpenTelemetry content attributes. The same release added `CLAUDE_CODE_OTEL_CONTENT_MAX_LENGTH` to configure that limit, so she adjusts that variable when 60 KB does not suit her logs.